A Helm pre-install hook called the setup Job and a Compose profile with a `setup` service both refer to the same thing in an MCP tunnel deployment on Claude Platform, a research preview feature. It provisions credentials for the tunnel's containers when you use programmatic access instead of supplying them by hand, and it also offers the `renew-cert` command. Its canonical name is the setup component, and it is the `setup` binary contained in the `mcp-proxy` image.